A developer testing a Claude API integration might send an open-ended prompt, see a direct answer with no retrieved content, and suspect a configuration error. That result is expected. When a question is general knowledge and points at no specific page, a supported model such as `claude-opus-5-6` replies without retrieving anything; asking for best practices in REST API design is a typical case. The web fetch tool is reserved for requests about a specific page or document, so a test of `web_fetch` should include one, such as an article URL to summarize.